A robotics company runs its build-triage agent on its own machines because the builds need local hardware. To let the agent remember flaky tests between sessions, an engineer wrote a script that copies a notes folder in before each run and copies it out afterward.

Claude Managed Agents can take over that job. Since August 19, 2026, sessions that run in a self-hosted sandbox can attach memory stores. The SDK worker does the copying: it downloads each attached store into the sandbox at the store's `mount_path`, then syncs the agent's changes back to the store.

This behavior is provided by the workers in the Python, TypeScript, and Go SDKs. If the company's sandbox uses one of those workers, the engineer attaches a memory store to the session, points the agent at its `mount_path`, and retires the copy script.